A new hire at a podcast network is asked to build a show-notes generator on the Claude API. On the API keys page of the Claude Console, the button she needs is greyed out. She has reloaded the page and tried another browser with no change.

When **Create key** is missing or disabled, or the Console says you don't have permission, the person to ask is an organization admin. The admin has three ways to help:

* Change her role, since roles determine who can create which Developer API key.
* Change the key creation settings, which are on the Console's Security page: **Allow creating new API keys** and **Allow creating new API keys in default workspace**.
* Create a service account key for her workload.

If the generator will run unattended for the whole team, the third option suits it, because that key doesn't stop working when one person leaves.